**Q: I tried deleting a user from our Anthropic organization and got back a 400 with `cannot_remove_last_member`. I'm pretty new to this. What does it mean and how do I get past it?**

That error comes from the Users API in Anthropic's organization API, and it means the user you tried to remove is the organization's only member. It carries HTTP status 400. To get past it, add another member to the organization first, then remove this one with `DELETE /v1/organizations/users/{user_id}`.

If you handle the error in code, its `error_code` is `"cannot_remove_last_member"`. The error also has a `details` field, which is a `CannotRemoveLastMemberErrorDetails` object. That object contains the same code again:

```
error_code: "cannot_remove_last_member"
```